**The "_preview" tools in the Asana connector**

`create_project_preview`, `create_task_preview` and `search_tasks_preview` are three tools listed for the Asana connector, the Claude marketplace entry that connects Claude to Asana. They share the suffix `_preview`. Two of the names begin with `create`, one referring to a project and the other to a task, while the third begins with `search` and refers to tasks. No other tool name shown on the connector's page ends in `_preview`.